**Running a Claude Code skill in a subagent, and waiting for it**

To give a skill its own subagent context, set the `context` field of its `SKILL.md` frontmatter to `fork`. A forked skill runs in the background by default. If you want the result within the same turn that invoked the skill, add `background: false`. That field defaults to `true` and has an effect only on forked skills. The type of subagent that does the work is chosen with the `agent` field, which is likewise for skills that fork.

```yaml
---
context: fork
background: false
---
```